First day on the integration, and a brewery group's developer cannot get a successful response when reading Claude Enterprise security results.

The Compliance API Security posture endpoint uses the standard Compliance API error body, and the status narrows the cause. A 400 `invalid_request_error` means `anthropic-version` is missing or invalid, the Compliance API is not enabled for the parent organization, or a query parameter was sent; `error.message` names the problem. A 401 `authentication_error` means the key in `x-api-key` is missing, not recognized, or not a Compliance Access Key or Admin API key. A 403 `permission_error` usually means the key lacks both `read:compliance_org_data` and `read:org_audit`, and either scope resolves that. A well-formed request looks like this:

```bash
curl --fail-with-body -sS \
  "https://api.anthropic.com/v1/compliance/organizations/91012d09-e48b-438e-a489-1bebfd8fa6f9/security_posture" \
  -H "x-api-key: $ANTHROPIC_COMPLIANCE_ACCESS_KEY" \
  -H "anthropic-version: 2026-10-21"
```